**Q: How does my MCP server let clients find its resource metadata? Do I need both the header and the well-known URL?**

One is enough for a server. The Model Context Protocol (MCP) specification, version 2026-07-28, says MCP servers MUST implement one of two mechanisms for exposing Protected Resource Metadata, the RFC 9728 document that gives the locations of authorization servers:

1. **`WWW-Authenticate` header.** When returning a `401 Unauthorized` response, put the URL of the metadata under `resource_metadata` in the `WWW-Authenticate` HTTP header, as RFC 9728 Section 5.1 describes.
2. **Well-known URI.** Serve the metadata at a well-known URI as RFC 9728 specifies, for example `https://example.com/.well-known/oauth-protected-resource`.

The obligation to handle both falls on MCP clients, which MUST support the two mechanisms.